**Variables a pinned plugin server may not set**

Five prefixes and one exact name are off limits when a plugin pins its server's packages for the Claude plugin directory. The prefixes are `PYTHON`, `UV_`, `BUN_`, `NPM_CONFIG_`, and `NODE_`, and the exact name is `PATH`. It makes no difference whether the server uses the Python form (`uv run` plus `uv.lock`) or the npm form (`npx` plus `package-lock.json`). Plugins from organizations with Verified status can run npm or PyPI packages this way. Before submitting, check for these names in the server entry's `env`.